A test in a piano-tuning business's booking tool asserts that no saved draft of the agent's notes is older than a month. It fails on the note about service areas, last edited five months ago, while the frequently edited pricing note passes.

The assertion is too strict for Claude Managed Agents memory stores (beta). Memory versions, the immutable `memver_...` snapshots created by each change, are kept for 30 days after being written, with one exception: the recent versions of a live memory are always kept, whatever their age. A memory that rarely changes, like the service-area note, might therefore still have history from well beyond 30 days ago.

The exception covers live memories and only their recent versions. Other past versions might be deleted once 30 days have passed, so history that the business wants to keep for longer should be exported through the API.